TTFT stands for time to first token. The clock for this metric starts when a prompt is sent to the Claude API and stops when the model generates the first token of its response. A token is the unit that language models count in place of words. TTFT is particularly relevant with streaming, the feature that returns a response before the full output is complete, when the goal is a responsive experience for users.